**My Mac's terminal already has access to Documents, so why does a Claude Code background session get `Operation not permitted` reading files there?**

Because the terminal's access and the background session's access are requested separately. On macOS, when Claude in a background session needs to read or write in a protected folder such as `~/Desktop`, `~/Documents`, or `~/Downloads`, the session host asks for access on its own, apart from your terminal. Having approved the terminal therefore doesn't settle the matter for the background session. When reads in those folders fail with `Operation not permitted`, the fix is to grant folder access to Claude Code's background sessions.